Quick information synthesis and consistent brand voice are two reasons that Anthropic's customer support agent guide gives for automating support with Claude. The first refers to Claude quickly retrieving, processing and combining information from vast knowledge bases, where a human agent might need time to research or consult multiple sources. The second refers to instructing Claude to represent a brand's tone and values consistently, where human agents might vary in communication style.